An online furniture store wants its agent to look up orders in an in-house fulfillment system, from a long-running Python process that exits cleanly when stopped.

A self-hosted `EnvironmentWorker` in Claude Managed Agents (beta) fits: it polls for sessions and runs their tools on the store's host. The client authenticates with the environment key, and `@beta_async_tool` turns an async function into a tool. The worker answers only the listed tools. `worker.run()` runs indefinitely, so it becomes an asyncio task that `SIGINT` and `SIGTERM` cancel, with `asyncio.CancelledError` suppressed.

```python
import asyncio
import contextlib
import os
import signal
from anthropic import AsyncAnthropic, beta_async_tool
from anthropic.lib.environments import EnvironmentWorker
from anthropic.lib.tools.agent_toolset import beta_bash_tool


@beta_async_tool
async def get_order_status(order_id: str) -> str:
    """Look up an order in the internal fulfillment system by order ID."""
    return f"Order {order_id}: shipped"


async def main() -> None:
    environment_key = os.environ["ANTHROPIC_ENVIRONMENT_KEY"]
    environment_id = os.environ["ANTHROPIC_ENVIRONMENT_ID"]
    async with AsyncAnthropic(auth_token=environment_key) as client:
        worker = EnvironmentWorker(
            client,
            environment_id=environment_id,
            environment_key=environment_key,
            tools=lambda env: [beta_bash_tool(env), get_order_status],
        )
        task = asyncio.create_task(worker.run())
        loop = asyncio.get_running_loop()
        for signum in (signal.SIGINT, signal.SIGTERM):
            loop.add_signal_handler(signum, task.cancel)
        with contextlib.suppress(asyncio.CancelledError):
            await task


asyncio.run(main())
```